Two things end pay-as-you-go use on a paid Claude plan (Pro, Max, or Ultra): hitting the monthly spend limit, or emptying the credit balance with auto-reload, the automatic purchase setting, turned off. Until then, requests made after exhausting a five-hour session limit, the weekly limit, or, on Max and Ultra, the Fable weekly limit are billed at standard API rates. This switch happens when the subscriber has enabled usage credits.